An operations director at a regional insurer wants to speed up how her team designs new business applications, but she worries that moving faster will mean skipping the controls her architects insist on. While browsing the Claude marketplace on claude.com, she finds the listing for Pega Blueprint, an AI-powered application design tool. Its tagline reads "AI-speed application design, built on enterprise-grade best practices." According to the listing, Blueprint accelerates delivery from early discovery all the way to production go-live, and it does so while keeping governance and best practices front and center. Those two claims match the two halves of her concern, speed and control. The listing carries an "Add to Claude" link, which opens in a new tab, for bringing the Pega Blueprint connector into Claude.